**Q: Our team spends half of every morning telling each other where things stand. What problem does Anthropic think Claude Code artifacts solve?**

Status reporting is the problem Anthropic points to. Artifacts are live web pages that Claude Code builds from a session's work and updates as that work continues. In its June 18, 2026 announcement, Anthropic said that they make it easier to collaborate on shared work, "so teams can spend more time building and less time communicating status updates." The idea is that teammates open and explore a page, such as a release checklist that fills itself out as work gets done, instead of waiting for someone to report progress.